**Q: Our capacity plans keep falling apart. Which mistakes does the capacity-plan skill in Anthropic's Operations plugin warn about?**

Four common pitfalls are listed in that skill, which lives in Anthropic's knowledge-work-plugins GitHub repository.

The first is planning to 100% utilization, where every hour is allocated and no buffer remains for surprises. The second is ignoring meeting load and the costs of context-switching. Third comes failing to account for vacation, holidays and sick time. The last is treating all hours as equal, which the skill sums up as "creative work ≠ admin work": an hour of one kind is not interchangeable with an hour of the other.